**Where is the next page cursor on a Python list result?**

A script may need only the first page of Message Batches plus the cursor for the page after it. The Anthropic Python SDK lets code work directly with the returned data instead of looping across every page:

```python
from anthropic import Anthropic

client = Anthropic()

first_page = client.messages.batches.list(limit=20)
print(first_page.last_id)
for batch in first_page.data:
    print(batch.id)
```

With an async client, the list call is preceded by `await`. The page's items are in `data`, and the cursor is in `last_id`.